The dpa-review component belongs to Privacy Legal, a plugin listed on the Claude marketplace. It reviews a Data Processing Agreement (DPA) against the user's own DPA playbook. During the review it auto-detects whether the user is the processor or the controller and applies the half of the playbook that matches that role. The listing says to use it for requests such as "review this DPA".